Newly hired as counsel at a furniture retailer, Hana asks for a legal review of an upcoming feature, and it halts before any analysis. She wonders what is missing.

The launch-review skill in the product-legal plugin of Anthropic's claude-for-legal repository tells Claude to begin by loading this file and to stop if it still holds placeholders:

```
~/.claude/plugins/config/claude-for-legal/product-legal/CLAUDE.md
```

The review depends on four sections of that file. `## Review framework` gives the categories to check. `## Risk calibration` says what blocks a launch and what is only FYI at this company. `## Launch review process` sets the output format, and `## Escalation` says when to route an issue up. The plugin's first-run cold-start interview builds the risk calibration table from the team's past launch reviews, and its configuration is stored in that file.